**Platform-team intake form: credentials, volumes and write access for an agent container**

*Workload.* One container per session for Claude Managed Agents (beta), self-hosted environment, Python SDK, with memory stores attached.

*Which API key does the client need?* None. The entrypoint opens `async with AsyncAnthropic() as client:` and runs `EnvironmentWorker(client, workdir="/workspace").handle_item()`, importing `EnvironmentWorker` from `anthropic.lib.environments`. The call takes no arguments, and the worker uses the work secret, a per-session value carried by the claimed work item.

*What happens if that secret is missing?* With memory support enabled, a work item that arrives without its `secret` for a session with stores fails. The worker doesn't fall back to running without memory. The spawn script reads the value from the work-item JSON and forwards it as `ANTHROPIC_WORK_SECRET`.

*Which host volumes are required for memory?* None. The image needs `/mnt/memory` to be writable, and the store directories can stay inside the container. The worker uploads before the sandbox exits, and a discarded sandbox leaves nothing to clean up.

*How may the platform stop the container?* With a signal that the entrypoint turns into cancellation, such as SIGTERM. A kill prevents the upload.

*Can the workload change a store attached with `access: "read_only"`?* The store itself stays unchanged. The `write` and `edit` tools refuse changes under its directory and return tool errors, which are the only memory errors the agent sees. The memory-store endpoints also turn away writes made with the session's `secret`.

*Is the local copy of that store immutable too?* No. A `bash` command can alter those files inside the container. The alteration never syncs to the store, and the next remote change overwrites it.